**Unstructured Transform: turning documents into structured data**

Unstructured Transform is a plugin listed in the Claude marketplace on claude.com under the tagline "Turn any document into AI-ready structured data." Its purpose is to take real-world documents and convert them into clean, structured data that is ready for AI use. A free Unstructured account is required, and the documentation is at docs.unstructured.io/transform.

The range of input is wide. According to the marketplace listing, the plugin reads PDF, Word, PowerPoint, Excel, HTML, email, scanned images and about 70 other formats. The content comes back in one of four forms: Markdown, element-level JSON, HTML or plain text. The listing describes this output as something an agent can act on immediately.

Between input and output sits a configurable pipeline with four stages. The first stage is partitioning, which divides a document into structured elements such as titles, paragraphs, tables, lists and images, together with layout and page metadata. The second stage, enrichment, is optional and applies vision-language passes, meaning passes that work with both visual content and text, to those elements. The third stage is chunking, which cuts the content into pieces suited to retrieval. The fourth stage generates embeddings, the numerical representations of content that are kept in a vector store.

Partitioning comes first, and the later stages build on it: the enrichment passes are applied to the elements that the partition step produced.